**Q: I set `forceLoginMethod` to `"console"` for our developers and believed that removed the no-API-key sign-in from Claude Code for good. One of them just got the option anyway. How?**

That setting alone hides the option only at first. When a user signs in from the terminal, `forceLoginMethod` is `"console"`, and no settings file sets `forceLoginOrgUUID`, Claude Code hides the keyless Claude Console sign-in until the user retries from the error screen after a failed sign-in. Your developer probably reached it through such a retry.

Claude Code doesn't offer the keyless option (available in v2.1.242 or later) when any settings file sets `forceLoginOrgUUID`. Before deploying that setting, give each developer a role that can create API keys, because without one they can't sign in to Console at `/login`.